At a small research lab, each scientist configured Claude Desktop locally to reach the lab's inference provider. The administrator, Hana, manages only updates through MDM. After complaints that shell commands in Code sessions couldn't reach any servers, she added a list of permitted hosts to that profile. On the next launch, the app had nothing to connect to.

The key she added was `allowedEgressHosts`. It must stay out of a Claude Desktop profile or policy that doesn't set a connection. With that key and no connection, the profile replaces the user's configuration, and Claude Desktop starts with nothing to connect to.

Hana can remove the key and have each user add hosts under **Capabilities > Allowed egress hosts** in the in-app configuration window. Alternatively, she can deploy a profile that holds the whole configuration, connection included, and set `allowedEgressHosts` there.